**Keeping past Claude conversations when an account is about to become inaccessible**

Once a Claude organization enforces single sign-on (SSO) through "Require SSO for Claude", anyone on the verified domain who is left out of the SSO application loses access to their existing Claude account, even though the account remains undeleted. Organizations planning to enforce SSO should therefore reach these employees before the change. The recommendation to pass along is that they save or export their conversation history.